Seer, Sentry's AI debugging agent, helped developers at different levels, according to Anthropic's case study on Sentry. Junior developers got support with complex issues that would typically require extensive system knowledge. Senior engineers got quick summaries, skipped hours of context review and moved to validating the analysis. Indragie Karunaratne, Sentry's Senior Director of Engineering, AI/ML, explained: "Seer leverages Claude's ability to quickly and accurately extract relevant patterns out of multimodal telemetry data."